**Specification: a conversation viewer that displays tool search activity**

*Scope.* Our internal viewer renders stored Claude API conversations in which Claude uses the tool search tool to discover deferred tools. This spec covers search status badges and how stored messages are treated.

*Requirement 1: read status from the body.* The viewer must not show success just because the response was HTTP 200. A search that fails during execution still returns 200. For each `tool_search_tool_result` block, check whether `content` has `"type": "tool_search_tool_result_error"`. If so, display its `error_code` and `error_message`. A broken regex, for example, yields `invalid_tool_input` and text such as "Invalid regular expression pattern: missing ) at position 1".

*Requirement 2: badge labels.*

| `error_code` | Label | Meaning |
|---|---|---|
| `invalid_tool_input` | Bad input | Invalid search input, such as a malformed regex or a pattern over 200 characters |
| `unavailable` | Didn't run | The search couldn't run, for example from a timeout or an unavailable service |
| `too_many_requests` | Rate limited | The rate limit for tool search operations was exceeded |
| `execution_time_exceeded` | Not expected | Defined by the API but not returned by tool search |

No separate "timeout" badge is needed, because timeouts arrive as `unavailable`.

*Requirement 3: hide blocks only on screen.* Users may collapse `server_tool_use` and `tool_search_tool_result` blocks visually. The stored assistant content must stay unmodified, since the next request passes it back unchanged with both block types included.

*Requirement 4: allow calls without a nearby search.* A deferred tool may be called many turns after its discovery. The API expands `tool_reference` blocks (pointers to discovered tools) across the whole history, so no repeat search is needed. The viewer should link such a call to the earlier result instead of flagging it.